Saving a fetched PDF from a Claude Platform response starts with decoding, because the web fetch tool delivers PDF documents as base64 data. The encoded file sits in the document block's `source`:

```json
"source": { "type": "base64", "media_type": "application/pdf", "data": "..." }
```

That document block is the `content` field of a successful fetch result. Next to it are `url`, which holds the address that was fetched, and `retrieved_at`, which records when the content was retrieved.